**Q: Which deployment run errors mean something is gone entirely, as opposed to archived?**

Five `error.type` values on a Managed Agents deployment run (Claude API, beta, returned by `GET /v1/deployment_runs`) report a resource that no longer exists:

- `environment_not_found_error`: the deployment's environment
- `vault_not_found_error`: a vault referenced by the deployment
- `file_not_found_error`: a file resource referenced by the deployment
- `skill_not_found_error`: a skill referenced by the deployment's agent
- `session_resource_not_found_error`: a referenced resource whose kind was not reported

With `skill_not_found_error`, the reference sits on the agent, so check the agent's skills. The last type doesn't say what kind of resource is missing. All five come with a human-readable `message`.